**The `multiagent` block and advisor model changes**

The `multiagent` block (`Multiagent` in C# and Go) on a Claude Managed Agents (beta) agent determines how to change the model of its advisor, the second model that the agent consults. Retrieve the agent and read the block's type:

* **`multiagent_20261001`:** send only the block's `type` and its `advisor` setting. The block's other settings are kept.
* **`coordinator`:** send the whole block as retrieved, with the advisor's new model in it. Each omitted setting takes its default.